`mcp_servers` travels with every request that uses MCP servers on a Claude API message thread (beta), continue requests included. The API stores neither the server URLs nor the authorization tokens, so it has nothing to reuse from an earlier turn. The field is fixed, which means it must match the create request, and a mismatch returns a 400 error with the code `thread_fingerprint_mismatch`. One part is excepted: each server's authorization token may differ from one request to the next.